**No profile yet: run setup before customizing**

A practice profile has to exist before it can be adjusted. In Anthropic's employment-legal plugin, a missing config or one still filled with `[PLACEHOLDER]` values means setup never happened, and the user should be told to run this command first:

```
/employment-legal:cold-start-interview
```

To detect that state, Claude is instructed to open `~/.claude/plugins/config/claude-for-legal/employment-legal/CLAUDE.md` along with the shared `~/.claude/plugins/config/claude-for-legal/company-profile.md` in the folder above. This check is the opening step of the `customize` skill in anthropics/claude-for-legal.